**Q: Automated reviews can get long. How does the `review-pr-ci` command in the Claude Cookbooks repository keep them readable for the PR author?**

The guidelines in the anthropics/claude-cookbooks `review-pr-ci` command address this in three ways. They say to keep the summary and the actionable feedback visible. They direct detailed analysis into the collapsed "Detailed Review" section, with the stated aim of reducing noise. They also call for checkboxes in the actionable feedback so that authors can track what they have addressed. The template shows checkbox items in this form:

```markdown
- [ ] `file.py:42` - Description of issue or required change
- [ ] General: Description of non-file-specific feedback
```

One form points at a file and line, and the other handles feedback that isn't tied to a particular file.